**Reviewing a PR that prefills on Claude Opus 4.5. What request mistakes should I flag?** *The last message is `{"role": "assistant", "content": "Category: "}`, and the author also wants structured outputs later.*

Both details are problems. That final `assistant` message is a prefill, text that Claude continues. On Claude 4.5 and earlier models, two prefill mistakes make the Claude API return a 400 error:

1. **The prefill ends with whitespace.** `"Category: "` has a trailing space, so it should be `"Category:"`.
2. **The same request sets `output_config.format`.** That field turns on structured outputs, which can't accompany a prefill.

Each 400 error's `message` says what caused it, so have the code log that field. Also note that Claude Opus 4.5 is deprecated on Anthropic-operated platforms, and its recommended replacement doesn't accept a prefill.